Six account coordinators at an events company each brief Claude in their own way, and their team lead gets six different styles of output back. She would like to set down once how the work should be done, so that results stop depending on who typed the request.

Plugins address this, according to the README of Anthropic's anthropics/knowledge-work-plugins repository. Claude Cowork already lets a user set the goal while Claude delivers finished, professional work. A plugin goes further by letting the user tell Claude four things: how they like work done, which tools and data to pull from, how to handle critical workflows, and what slash commands to expose. The stated purpose is that a team gets better and more consistent outcomes.

In practice she would put the team's processes into a plugin's skill files and point its `.mcp.json` file at the team's tools.